**Q: Hi! Still learning this stuff. My MCP server reads `Cookie` and `X-Real-IP`, and both are missing whenever the request arrives through our Claude Enterprise MCP tunnel. Did I misconfigure something?**

No, that's how the tunnel's proxy behaves. The proxy, which passes requests on to your MCP server, removes `Cookie`, `Forwarded`, `X-Forwarded-*`, `X-Real-IP`, and similar request headers. It doesn't add forwarding headers of its own either, so none of them reach your server over the tunnel. Write the server so that it doesn't rely on those headers for tunnel traffic. One case has a specific fix: a server that builds its public URL from forwarding headers or from `Host` needs the tunnel hostname set in its configuration.